**Checking prerequisites in Google Cloud**

Leila administers cloud accounts for a university research group. The datasets Claude should read sit in a project owned by a lab, while her own permissions to create identity infrastructure are in a separate shared project. She also already has a workforce identity pool and wonders whether to reuse it.

For a Claude Tag Google Cloud identity connection, she needs a workload identity pool and a provider inside it. They can be created in any Google Cloud project; that project doesn't have to own the resources, so her shared project works. The existing workforce identity pool can't be reused, because workforce identity pools aren't supported.

She must also be able to grant IAM roles on the resources Claude will use, and she should know which Google API hosts Claude will call, for example `storage.googleapis.com`.